A code review bot re-sends a long conversation on every request, including guidance it received earlier from a stronger model. Its developer sees that guidance come back as unreadable encrypted data and worries that it will spoil the savings on repeated input.

The advisor tool (beta) on the Messages API has two independent prompt caching layers: one for the executor, the model doing the review, and one for the advisor it consults. This concern falls on the executor side. The `advisor_tool_result` block is cacheable like any other content block, so a `cache_control` breakpoint placed after it in a later request hits.

Caching behaves identically whether the client received `text` or `encrypted_content`, because the executor's prompt always contains the plaintext advice. The advisor-side layer is separate and is turned on with `caching` on the tool definition.